Valuation and financial analysis at an institutional grade are areas where Claude can be equipped with specialized Skills. An analyst assessing a growth equity deal, for instance, may want valuation frameworks rather than data access alone. Skills of this kind, built for institutional-grade analysis and frameworks, are provided through Claude for Financial Services as one of its expanded services.